Reading through audit events, a site reliability engineer finds a network rule approved that nobody on his team remembers approving. In NVIDIA OpenShell, the event itself shows whether the gateway did it.

The OpenShell v0.1.2 policy advisor guide in anthropics/claude-quickstarts explains that when auto-approval is enabled and the prover, the gateway's automated check, finds nothing new, the gateway approves the chunk (one accepted operation of a proposal) with actor `system:auto`. The `CONFIG:APPROVED` audit event then carries `auto=true`, `source=<mode>`, `prover_delta=empty` and `resolved_from=<gateway|sandbox>`. On the agent's side, the `/wait` call on that chunk returns approved in about 1 second.

If the prover does find something, or if `proposal_approval_mode` is `"manual"` or unset, the chunk lands in `pending` for human review.